An open-source maintainer lets her agent reach a broad family of hosts, yet she wants one bad site blocked no matter what, along with every attempt to connect anywhere on port 22.

Anthropic Sandbox Runtime (srt) handles this with `network.deniedDomains`, an array of denied domains. It is checked first and takes precedence over `network.allowedDomains`, so a destination that matches both lists is denied. Entries accept the same `:port` suffix as the allow list, and a bare `*` (or `*:22`) is accepted for deny-all.

```json
{
  "network": {
    "allowedDomains": ["github.com", "*.github.com"],
    "deniedDomains": ["malicious.com", "*:22"]
  }
}
```

With these settings the GitHub hosts remain allowed, `malicious.com` is denied on any port, and port 22 is denied for every destination, including the allowed GitHub hosts.